A build engineer upgrades his team's Claude Code self-hosted runner and finds that reading one large repository with git now fails in sessions where the workspace hasn't been trusted. Searches into its submodules are refused as well.

This is a breaking change in Claude Code 2.1.353. On the self-hosted runner, git reads without workspace trust now fail on a split index, and they refuse to search submodules.

If the repository uses a split index, this git command undoes it:

```bash
git update-index --no-split-index
```

That command deals with the split index. The refusal to search submodules is a separate part of the change, and it applies to git reads made without workspace trust.